The tax-season-organizer skill in Anthropic's Small Business plugin includes a self-employment (SE) tax section in its quarterly estimated tax summary. The calculation runs on annualized net profit, meaning the full-year estimate derived from year-to-date profit. That amount is multiplied by 92.35% and then by 15.3%. The section also shows the deductible half of the SE tax. The plugin does not give tax advice, and the summary is meant for an accountant's review.